Anyone who needs the binding rules for server-side disconnects on the Model Context Protocol's Streamable HTTP transport should read the current MCP specification together with its changelog. The original proposal for that behavior, created on 2025-10-22, captures only the design as it stood when accepted and leaves out later protocol changes. That proposal is SEP-1699, whose status is Final, and its value today is as a historical account of the accepted design.